**Q: I run marketing on Omnisend and I can never tell which parts are pulling their weight. If I add Omnisend MCP to Claude, can I just ask it that kind of thing?**

Yes, according to the plugin's listing in the Claude marketplace. It says that with Omnisend MCP you can "Ask what's working, where customers drop off, and what to improve next." Those are three separate questions: which parts of your Omnisend marketing perform, at what point customers leave, and which change to make after that. The same listing says you can explore your Omnisend data directly from Claude, and that you can create campaigns and automations and build segments there as well.